Eligibility for Enterprise Frontier Safeguards (EFS) carries forward from the time a platform first served a customer with EFS. A customer who was eligible at that point stays eligible after coming off the eligibility list, with one exception: Anthropic can tell the platform otherwise. The platform still checks for new versions of the list, and it applies the newest version to customers it hasn't yet given the eligibility mark.